# Worked example: a card playground, from state to prompt

A card component, with shadow depth, radius, content layout and image as its variables, is one of the example topics in the design-playground template of the playground skill (Playground plugin, anthropics/claude-plugins-official). Related topics are a button style explorer (radius, padding, weight, hover/active states) and a modal/dialog (width, overlay opacity, entry animation, corner radius).

The preview is drawn by the template's `renderPreview()` function, which writes state values straight onto an element's inline styles:

```javascript
const el = document.getElementById('preview');
el.style.borderRadius = state.radius + 'px';
el.style.padding = state.padding + 'px';
el.style.boxShadow = state.shadow
  ? `0 ${state.shadowY}px ${state.shadowBlur}px rgba(0,0,0,${state.shadowOpacity})`
  : 'none';
```

Suppose `state.radius` is 12, `state.shadow` is true, `state.shadowY` is 4, `state.shadowBlur` is 12 and `state.shadowOpacity` is 0.1. The radius becomes `12px` and the shadow becomes `0 4px 12px rgba(0,0,0,0.1)`. If `state.shadow` were false, the shadow would be `'none'` whatever the other three shadow values held.

The user then copies the prompt output into Claude. The template asks for that text to read as a direction to a developer, not a spec sheet, and offers this sample:

> "Update the card to feel soft and elevated: 12px border-radius, 24px horizontal padding, a medium box-shadow (0 4px 12px rgba(0,0,0,0.1)). On hover, lift it with translateY(-1px) and deepen the shadow slightly."

The wording also depends on how the user styles things. Someone working in raw CSS gets CSS properties, and someone working in Tailwind gets suggested Tailwind classes.